Nadia inherited a shared drive where SOX control testing files are scattered by tester name. She wants folders an auditor can navigate.

The audit-support skill in Anthropic's finance plugin (knowledge-work-plugins repository) suggests organizing by control area under each year:

```
SOX Testing/
├── [Year]/
│   ├── Scoping and Risk Assessment/
│   ├── Revenue Cycle/
│   │   ├── Control Matrix
│   │   ├── Walkthrough Documentation
│   │   ├── Test Workpapers (one per control)
│   │   └── Supporting Evidence
│   ├── Procure to Pay/
│   ├── Payroll/
│   ├── Financial Close/
│   ├── Treasury/
│   ├── Fixed Assets/
│   ├── IT General Controls/
│   ├── Entity Level Controls/
│   └── Summary and Conclusions/
│       ├── Deficiency Evaluation
│       └── Management Assessment
```

Revenue Cycle is the control area shown in detail, holding a control matrix, documentation of walkthroughs (tracing a transaction end to end through the process), one test workpaper per control, and supporting evidence. Summary and Conclusions keeps the deficiency evaluation and the management assessment.